**Symptom lookup: the EFS program status webhook**

Use this when a platform offering Enterprise Frontier Safeguards (EFS) sees odd behavior around the event that signals a customer's status might have changed.

**No events arrive.** Confirm the subscription. In the Claude Console the endpoint must be subscribed to **Program status updated**; through the API, `enabled_events` (Java and PHP: `enabledEvents`; C# and Go: `EnabledEvents`) must contain `user_profile.program_status_updated`. Confirm the platform too, since organization webhooks are limited to Claude Platform. Missing access is seldom the cause, because organizations approved to offer EFS usually don't have to request it. Some changes are never reported by this event, which is why scheduled profile checks continue alongside it.

**Registering the endpoint returns 403 or 404.** Follow the webhook registration fixes.

**Retrieving the profile returns 404.** This is a different error from the registration one. The user profile identified by the event's `data.user_profile_id` has been deleted.

**The profile seems to be ahead of the event.** Nothing is broken. The handler is meant to retrieve the profile for every event and act on `programs.efs`, and that status may have moved on since the event fired.

**`programs.efs` comes back empty.** The empty value depends on the language: `null` generally, `None` in Python and Rust, `nil` in Ruby, `Optional.empty()` in Java. Check whether your team removed the customer's eligibility mark. If it did, the empty value is the expected result and needs no action. If nobody removed it, work through the troubleshooting procedure named "A customer has no status".